An HR specialist has written out her company's colors, fonts and templates for Claude, but her notes never say what to do first. She looks for an example that turns reference rules into an order of work.

The applying-brand-guidelines example skill in the claude-cookbooks repository does so in its application instructions. A skill is a package of instructions, code and resources that Claude loads for a task. This one gives Claude six steps for creating any document. First, start with brand colors and fonts. Second, apply the appropriate template structure. Third, include the logo on the first page or slide. Fourth, use consistent formatting throughout. Fifth, review against brand standards. Sixth, ensure a professional appearance.

For her onboarding deck, that sequence would settle palette and type before slide templates, and it would leave the review against the brand standards until the content is formatted.